**Postmortem: a nightly cleanup job stopped after a role change**

*Platform:* Claude Models on Google Cloud (Anthropic managed)

**Summary.** A nightly job that removes old message batches and uploaded files began failing after its identity was moved from `roles/claude.user` (Claude User) to `roles/claude.viewer` (Claude Viewer). Google Cloud returned HTTP 403 for each write call.

**Cause.** The platform controls access with Google Cloud IAM. Each API route needs one permission from the `claude.googleapis.com` service, and a caller without that permission receives HTTP 403. The reviewer who changed the role saw the job's listing calls and took it for a read-only tool. The job also made these calls:

| Call | Permission needed |
| --- | --- |
| `POST /v1/messages/batches/{message_batch_id}/cancel` | `messageBatches.cancel` |
| `DELETE /v1/messages/batches/{message_batch_id}` | `messageBatches.delete` |
| `DELETE /v1/files/{file_id}` | `files.delete` |
| `POST /v1/files` (uploading a run summary) | `files.create` |

Among the predefined roles, only `roles/claude.user` and `roles/claude.admin` hold these four permissions.

**Why the failure looked partial.** The listing calls kept succeeding, since Claude Viewer includes `get` and `list` permissions. The job found its targets and then failed when it tried to act on them.

**Fix.** The team restored `roles/claude.user`. That role contains everything in `roles/claude.viewer` plus every other permission on workspace resources. Examples are `messages.create`, `messages.countTokens`, and `environments.processWork`, along with the four in the table. The job didn't need `roles/claude.admin`.

**Follow-up.** A second service had been scheduled for the same role change. It submits batches with `POST /v1/messages/batches`, which needs `messageBatches.create`. That permission is also limited to Claude User and Claude Admin, so the team canceled the change and the service kept `roles/claude.user`.